**`deny` vs `mask` in Claude Code's `sandbox.credentials`: what's the difference?**

Both are values for an entry's `mode`, and both keep a secret from sandboxed commands, but by different means.

With `deny`, the secret is withheld. For a file, its contents are hidden. For an environment variable, Claude Code removes it from the environment that sandboxed commands start with.

With `mask`, the command sees a placeholder in place of the value, and the sandbox proxy swaps the real value in on outbound requests.

Claude Code honors `mask` entries only from user settings, managed settings, and the `--settings` flag. `deny` protection for files belongs to the filesystem layer and stops applying if you disable filesystem isolation.